**My reviewers left comments all over my report. Do I have to paste each one into the Claude sidebar and explain which sentence it's about?**

Pasting isn't necessary. Claude for Word, the Word add-in for Pro, Max, Team, and Enterprise plans, has comment-driven editing: Claude reads the comment threads in your document and understands what text each thread is anchored to.

Type "Work through my open comments" and Claude takes them one by one. For each comment it does two things. It edits the anchored passage, and it replies to the thread with a note explaining what it did. To handle a single thread instead, point to it with a prompt like "Address the comment on the liability section."